A platform engineer at a logistics firm maintains a small proxy through which all outgoing API traffic passes. The proxy drops every header that is not on its list, and he has been adding names by trial and error whenever a team's request for a new agent run behaves unexpectedly.

For Managed Agents in the Claude API (beta), the Create Session endpoint, `POST /v1/sessions`, accepts three optional headers that his list should let through:

- `anthropic-version`, a string
- `anthropic-beta`, an array of beta values
- `anthropic-workspace-id`, a string

All three are marked optional for this endpoint, so the proxy should forward them when a client sends them. Because `anthropic-beta` is an array, his forwarding code has to cope with more than one value and not just a single string.